# Decision guide: web fetch in the Messages API or in Managed Agents

Web fetch is the Claude Platform tool that retrieves full content from webpages and PDF documents. It is available on every model, so the choice between the two products depends on the settings you need.

| Question | Messages API | Managed Agents |
| --- | --- | --- |
| How is it turned on? | Add a `web_fetch` tool to the request's `tools` | Add the agent toolset, where it is on by default |
| Where do settings go? | On the tool definition | On the toolset's `web_fetch` entry |
| Domain lists | Yes | Yes, with no paths |
| `max_content_tokens` | Yes | Yes |
| `max_uses` | Yes | Not available |
| `citations` | Yes | Not available |

Managed Agents also lacks `cache_control` for web fetch.

**Choose the Messages API** when you need the `citations` setting or a cap on fetch calls through `max_uses`.

**Choose Managed Agents** when domain lists without paths and a content token limit give enough control. It offers web fetch on the Claude API, Claude Platform on AWS and Claude Models on Google Cloud (Anthropic managed).

**Check the tool version for data retention.** Web fetch is eligible for zero data retention (ZDR), with restrictions that apply to Covered Models. Versions `web_fetch_20260209` and later use dynamic filtering, in which code filters fetched content before it reaches the context window. For that reason they are not eligible for Legacy ZDR or EFS ZDR by default. In the Messages API, this setting on the tool turns dynamic filtering off:

```json
{
  "type": "web_fetch_20260318",
  "name": "web_fetch",
  "allowed_callers": ["direct"]
}
```